**Q: Someone in our standup claimed that with Azure-hosted Claude in Microsoft Foundry, literally nothing is stored outside Azure. True?**

Not quite. For Claude in Microsoft Foundry deployments with the Hosted on Azure option, Anthropic processes prompts and completions on Azure infrastructure and stores retained content there too. Retained content includes content that Anthropic's safety systems flag for Anthropic to review.

The exception is operational data that contains no prompts or completions. Anthropic stores that on its own systems, outside Azure. Examples are safety classifier scores, identifiers, and usage and billing data. A more accurate version of your colleague's claim is that retained content is stored on Azure infrastructure, while this operational data sits with Anthropic. The description applies to deployments hosted on Azure, not to the Hosted on Anthropic option.